Having written the class that will handle Zoom video frames, a junior developer at a telehealth startup wonders how to hook it up: construct the SDK's object directly, or call a capitalized factory function?

Neither is right. Step 5 of the Windows Meeting SDK raw video capture guide, in the Zoom plugin of Anthropic's knowledge-work-plugins repository, says to use the global function `createRenderer()`, with a lowercase c, not `CreateRenderer()` or `new`. It takes the address of an `IZoomSDKVideoSource*` and the delegate, her frame-receiving class. The delegate itself is allocated with `new`, and the example deletes it if creation fails.

```cpp
IZoomSDKVideoSource* videoHelper = nullptr;
ZoomSDKRendererDelegate* videoDelegate = new ZoomSDKRendererDelegate();

SDKError err = createRenderer(&videoHelper, videoDelegate);
if (err != SDKERR_SUCCESS || !videoHelper) {
    std::cerr << "[VIDEO] Failed to create renderer: " << err << std::endl;
    delete videoDelegate;
    return;
}
```